AI Fluency for pK-12 Train the Trainer, a Claude Academy course for pK–12 educators who will train their colleagues, is based on the AI Fluency Framework. Two professors developed that framework: Prof. Rick Dakan of Ringling College of Art and Design and Prof. Joseph Feller of University College Cork.